**Q: I assumed the optional settings on a Claude API tool definition were all independent. Can I stack whichever ones I like on one tool?**

Mostly, provided the tool supports each property, but two pairings aren't allowed.

First, a tool with `defer_loading: true` (loaded on demand by tool search) can't also carry `cache_control` (a prompt-cache breakpoint). Move the breakpoint to a tool that isn't deferred.

Second, a user-defined tool with `strict: true` (names and inputs follow your definitions) can't list a code execution caller in `allowed_callers`, the array that restricts who can call the tool. These properties conflict on a user-defined tool:

```json
{
  "strict": true,
  "allowed_callers": ["code_execution_20260120"]
}
```

Other combinations are fine, such as `strict: true` together with `cache_control` on the same user-defined tool.